Seven platform entries share the same "stable" label: Microsoft Foundry, Claude Platform on AWS, Amazon Bedrock, Amazon Bedrock (bedrock-runtime), the Claude API, and the Anthropic managed and Google managed variants of Claude Models on Google Cloud. What they support is the Messages API tool loop with thinking, where Claude thinks and calls a tool and your code returns the result. Its overall status is stable as well. It is also ZDR (zero data retention) eligible, although Covered Models are subject to restrictions.